Newly moved to the payments team, Oluwaseun expected Claude to pick up his GitHub pull requests unprompted, as it did in his previous repository. Here nothing happens after he opens one.

PR Steward, the Claude Code feature that he is used to, doesn't start by itself under any of these settings:

- The repository is set to **Manual**.
- His own PR Steward option is **Off**.
- His own PR Steward option is **Only when tagged**.

None of the three blocks him from asking. On a person's pull request, he starts PR Steward with a comment:

```
@claude steward
```

This fix is for pull requests that people open. On a bot's pull request in a **Manual** repository, an Owner of the Claude organization has to set the repository's **Steward** setting to **On** before the comment is posted.